For a model that came out after your self-hosted Claude Managed Agents server's release, `system.message` events start out disabled. This applies to every inference provider, including the Claude API and Amazon Bedrock, where the server usually finds the newer model without configuration. Before enabling these events for the model, check the model entry setting that relates to them, which is named `system_message_supported`.